**Three places to set OAuth sign-in for Claude Desktop's managed MCP servers**

An administrator who needs to set up OAuth for a remote managed MCP server in Claude Desktop can reach the same fields by three routes. A configuration delivered through MDM or bootstrap expresses them as `oauth` keys inside a `managedMcpServers` entry. The in-app configuration window shows them as well. The third route is the Enterprise Admin Console (claude.ai → **Organization settings**), where the **Connectors** page under **Desktop 3P** lists **Managed MCP servers** and gives each remote entry an **OAuth** menu.